Roof surveys at a solar installer are reviewed in a web viewer on a very large viewport. The developer returns captures untouched, expecting the Claude API to shrink them, and requests get rejected.

Images returned for the browser use tool (`browser_toolset_20260801`) are never downscaled by the API. A `screenshot` or `zoom` image is rejected if it exceeds the model's image size limits. A stricter per-image limit takes effect once a request holds more than 20 images.

The executor therefore resizes before returning the image. Claude's coordinates then refer to the smaller picture, so they must be scaled up by the inverse factor before reaching the browser. In Python:

```python
FACTOR = 0.5  # example: screenshots are halved before being returned

def to_browser_pixels(target):
    return round(target["x"] / FACTOR), round(target["y"] / FACTOR)
```

Keeping one factor also keeps screenshots a consistent size, which Claude relies on to infer the viewport.